**We route requests across three Claude models. Is there one thinking-off setting that I can hardcode for all of them?**

No, the value depends on the model. On Claude Platform, Claude Haiku 5.5 and Claude Opus 5 turn thinking off with `disabled`, and Claude Sonnet 5.5 uses `between_tools`:

```json
{"thinking": {"type": "disabled"}}
```

```json
{"thinking": {"type": "between_tools"}}
```

Have your router send the first to Claude Haiku 5.5 and Claude Opus 5, and the second to Claude Sonnet 5.5. One condition is common to all three models: thinking can be off only when effort, set in `output_config.effort`, is `high` or lower. If a route uses a higher level, lower it to `high` or use adaptive thinking, `{"type": "adaptive"}`, for that route.